Stale output from earlier tool calls may simply need to leave a Claude API conversation, with no digest written in its place. The same can be true of old thinking blocks. Summarizing older turns, which is what the beta compaction feature does, isn't the match for that goal. Rule-based clearing of those two kinds of content is handled by context editing.